**I went to + > Design system > New design system in Claude's message box and now it wants me to choose "Using Claude" or "Using Claude Code." What's the difference?**

Using Claude opens an empty design system next to a new conversation. From there you can upload brand files, pull from tools you've connected, or describe the brand in your own words. Using Claude Code is meant for a design system that already exists in a code repository, and Claude Code reads the tokens and components in that repo. If your brand lives in a guidelines PDF or a shared drive, Using Claude fits. Design systems are in beta on Pro, Max, Ultra, Team and Enterprise plans and aren't available on Free.